An application security manager counts by hand, from chat messages, how often developers ask Claude to start repairing a flagged weakness. The Compliance API already logs those moments. In `GET /v1/compliance/activities`, a `claude_code_security_vulnerability_fix_session_created` activity records that a Claude Code remediation session was created for a Claude Code Security vulnerability finding.

```
GET /v1/compliance/activities?activity_types[]=claude_code_security_vulnerability_fix_session_created
```

Each entry carries `scan_id`, the tagged ID of the scan that the finding belongs to, and `session_id`, the ID of the created remediation session. The optional `access_via` field shows how the actor was authorized, with values such as `"owner"`, `"member"` or `"organization_share"`. It is absent when no project relationship was involved and on events recorded before the field was introduced.

The activity records that a session was created. A finding being marked fixed appears separately, as `claude_code_security_vulnerability_updated`.